**Q: We're choosing between Rust and Go for a Claude service that calls tools. Any difference in how much loop code we'd write?**

There is one. The Rust SDK doesn't have a tool runner, and the Go SDK does. The tool runner is a beta helper that runs tools when Claude calls them, handles the request/response cycle, manages conversation state, and provides type safety and validation. It is available in the Python, TypeScript, C#, Go, Java, PHP and Ruby SDKs.

Rust can still do tool use, through the manual loop: your code handles the tool calls, the tool results and the conversation management. If your service needs human-in-the-loop approval, custom logging or conditional execution, the manual loop is the recommended route in Go too.